**How to pull a complete daily cost series from the Claude API**

This procedure uses `GET /v1/organizations/analytics/cost`, the beta Get Cost By Dimension endpoint. Use an Admin API key or a key with the `read:analytics` scope. The endpoint is unavailable to organizations with HIPAA readiness enabled.

1. **Ask for daily buckets.** Set `time_bucket_width=1d` (`1h` and `1m` are the other widths). The response then has one row for each bucket and dimension combination with usage, and a row's `starting_at` and `ending_at` give that bucket's bounds. Supply `ending_at`, which becomes mandatory once a width is set.
2. **Order by the calendar.** Send `order_by=time`. Buckets arrive newest first unless you add `order=asc`. Inside one bucket, rows run from the highest `amount` down. This ordering depends on step 1: with no bucket width, `time` sorts exactly like `amount`.
3. **Choose a page size.** `limit` accepts 1 to 1000 and defaults to 20. Time buckets count toward it, so 30 days of three models with daily usage fill 90 row slots. The extra fan-out rows created by grouping on `cost_type` or `token_type` do not count, so `data` can be longer than `limit`.
4. **Follow the cursor.** Copy `next_page` from the response into the `page` parameter of the next request. The cursor is opaque, so pass it along unchanged.

The first request, with the query wrapped for reading:

```http
GET /v1/organizations/analytics/cost
  ?starting_at=2026-09-01T00:00:00Z
  &ending_at=2026-10-01T00:00:00Z
  &time_bucket_width=1d
  &group_by[]=model
  &order_by=time
  &order=asc
  &limit=1000
anthropic-beta: analytics-usage-cost-2026-08-24
```

Later requests add `&page=` followed by the previous response's `next_page` value, for as long as `has_more` indicates further rows.